**Listing, reading, adding and editing Claude Tag domain entries**

An administrator reviewing which requests a Claude Tag Bundle allows or blocks can page through all of its domain entries with `GET /domains`, then fetch a single one with `GET /domains/{domain_id}`. Creating and editing both use `POST`, and both respond with the entry: a new one goes to `/domains`, and a change goes to `/domains/{domain_id}`. All four requests belong to the beta Claude Tag API for Claude Enterprise organizations, and the full URL for the list looks like this:

```
GET https://api.anthropic.com/v1/organizations/claude_tag/bundles/{bundle_id}/domains
```